**Who handles the payment when you subscribe to Claude on a phone**

Noor, a travel nurse, upgraded to Claude Max on her Android phone between shifts. Her father did the same with Claude Pro on his iPhone. When they sit down at the family computer to review their subscriptions, neither is sure where these two are managed.

The answer is on their phones. A Pro, Max, or Ultra plan bought through Claude for iOS has its subscription and payment handled directly on the iOS device, and one bought through Claude for Android has them handled directly on the Android device. Cancellation follows the platform used to sign up. Noor opens "Billing" in Claude for Android and taps "Manage subscriptions," which leads to Google Play. Her father opens "Billing" in Claude for iOS and selects "Manage subscription."